# Worked example: a job finishes after Claude returned an empty response

Async tools on the Claude Messages API let an application answer a slow custom tool call with a `tool_result` whose `status` is `"running"` (a running result) and deliver the outcome afterward. The feature needs no beta header of its own.

Suppose a coding agent starts a test run as job 12. The application answers call `toolu_01` with its first running result and sends the request. Claude's response is empty, so the application leaves it out of `messages`, and the `user` message with the running result is still last. Then job 12 finishes.

A message can hold only one result per call, so the final result can't sit beside the running one. The application swaps the running block for the final result alone and keeps the job ID in the text:

```json
{
  "role": "user",
  "content": [
    { "type": "tool_result", "tool_use_id": "toolu_01", "content": "Job 12: 227 passed, 1 failed: test_login" }
  ]
}
```

The earlier wording that the tests were still running is gone, because such text in this block can lead Claude to call `wait` and not report the outcome.

Had the message held other blocks, they would remain untouched. That includes the answer to a call of the wait tool, which Claude uses when it has nothing to do until a result arrives. The answer records how that wait ended, so it stays even when a new result lands next to it.

Two side effects are worth checking. A late result, meaning a further result for an already answered call, normally goes at the end of `messages` and leaves the prompt cache intact. After an empty or omitted response, it can invalidate the cache from the previous result on. Also, the `thread` field works with async tools only with limits, so an application that sends `thread` should review those limits before changing an earlier message.